**How to handle a visitor invitation with the Zoom Rooms API**

These steps use the Visitor Management endpoints listed in `rooms.md`, the Zoom Rooms API inventory in the rest-api skill of the partner-built Zoom plugin (repository anthropics/knowledge-work-plugins). That file mirrors Zoom's official API Hub OpenAPI document at https://developers.zoom.us/api-hub/rooms/methods/endpoints.json. Every path below is relative to the base URL `https://api.zoom.us/v2`.

1. Confirm scopes first. The plugin's reference states that scope names are set per operation and are frequently granular, so look up the exact scopes on the API Hub page for each operation before writing code.
2. Send the invitation with `POST /visitor/invitation`, operation ID `createInvitation`.
3. Read its details with `GET /visitor/invitation/{invitationId}` (`getInvitation`).
4. If plans change, send `PATCH` to the same path to update the invitation (`updateInvitation`), or `DELETE` to remove it (`deleteInvitation`).
5. To see the visitors for a location, call `GET /visitor/invitation` (`invitationList`), which returns a list of visitors by location.
6. When the guest arrives, check them in with `POST /visitor/invitation/{invitationId}/checkin` (`checkinVisitor`).

With the base URL attached, the sending and check-in calls look like this:

```
POST https://api.zoom.us/v2/visitor/invitation
POST https://api.zoom.us/v2/visitor/invitation/{invitationId}/checkin
```

Both are POST requests, and the path tells them apart. Sending an invitation targets the collection path and carries no identifier, while check-in names one invitation through `{invitationId}` and adds the `/checkin` suffix.